Should users see a digest of the model's reasoning, or just a quick summary of each status note? For an agent on Claude Fable 5.2, the answer picks the display value. Status notes plus summarized reasoning correspond to `display: "summarized"`. A short summary per note corresponds to `display: "updates"`, a beta value sent with the `thinking-display-updates-2026-08-18` header. Both are set through `thinking.display`, and in both cases the interface should draw every non-empty `thinking` block that falls between tool calls.